**Q: If an NDA comes through with nothing wrong, the nda-review skill keeps the write-up short, correct? I don't want to read pages for a routine one.**

Correct. The nda-review skill in Anthropic's commercial-legal plugin includes a "Clean NDA rule" for this case. When an NDA passes all checks with no flags, the Executive Summary of the triage report should say only:

> "No red flags identified. Route for signature per standard process."

The skill also tells Claude directly not to produce a lengthy report for a clean NDA. The rule's condition is strict: every check has to pass, and no item can be flagged.